Moving frame delivery onto its own thread is the fix when raw frames are not getting out through the Zoom Meeting SDK for Windows. The Zoom plugin's "Send Raw Data (Virtual Camera & Microphone)" guide, in anthropics/knowledge-work-plugins, attributes this failure to code that blocks inside an SDK callback. Instead of sending frames in the callback itself, the application spawns a thread from the virtual camera's `onStartSend`:

```cpp
void onStartSend() override {
    std::thread([this]() { SendFrames(); }).detach();
}
```